Estimating a sprint, the lead at a language-exchange app budgets half a day to get an agent's code running on the app's servers, assuming a ready-made TypeScript helper will handle job pickup. The app uses Claude Models on Google Cloud (Anthropic managed).

Self-hosted environments for Claude Managed Agents are supported on that platform, but the estimate needs revising. The worker, the process that claims work and runs tools, has to be written by the team. Neither `ant beta:worker` nor the Python, TypeScript and Go SDK worker helpers support the platform. The custom worker calls the Environments Work endpoints directly, authenticates with Google Cloud credentials, and needs `roles/claude.user` on the project.

A second plan also changes. If the agent should remember learners between sessions, memory stores aren't supported on self-hosted sessions there, although sessions on `cloud` environments attach them as usual.